Claude Opus 5.5 generates output more than 30% faster than Claude Opus 5, according to Anthropic. The practical benefit is less waiting on long runs, which Anthropic noted matters as Claude works longer unattended or uninterrupted. Anthropic was explicit about the limits of this gain: the faster output does not increase the cache hit rate, and it does not reduce the number of tokens used.